The error handler in a concert listings aggregator watches for one code to tell it that the page retrieval cap was hit. After the developer upgraded the tool version, some over-limit runs slipped past that check.

```python
tools=[{"type": "web_fetch_20260318", "name": "web_fetch", "max_uses": 5}]
```

In the Messages API, exceeding `max_uses`, the per-turn fetch limit of Claude's web fetch tool, shows up in two ways. When Claude calls web fetch directly more times than allowed, the `web_fetch_tool_result` is an error with the code `max_uses_exceeded`. When Claude calls it from code execution more times than allowed, the code execution run ends with an error instead.

The second path comes with dynamic filtering, where Claude runs code to filter fetched content. It exists in `web_fetch_20260209` and later, with Claude 4.6 and later models and Claude Mythos Preview. The handler needs to cover both outcomes.